The workspace used for customer-managed encryption keys (CMEK) with AWS KMS on Claude Platform must be one that retains data. A new workspace is ideal, since whatever data a workspace already holds stays under Anthropic's key, not the customer's. Claude Enterprise has a different item to check before setup: CMEK turns off or changes some features, and the organization should know which ones.